Applications that call the Claude API with a workspace's keys lose those keys if Terraform destroys the workspace. In the Anthropic provider (beta), that operation is a permanent archival that also ends the API keys, and the resource type concerned is `anthropic_workspace`. A skill's version history is exposed in a comparable way, since one destroy removes all versions together; the type there is `anthropic_skill`. Read a plan for destroy actions on either type before approving it.